An organization owner in Claude Enterprise can select only Compliance API scopes, and only on a key for their own organization, so the audit scope has to be requested from the primary owner. No one else can create an Enterprise Admin API key with it. Even then, the new key is confined to the organization where it was made. The scope governed by these rules is `read:org_audit`.